**My pooled budget priority list is being ignored**

*I put `pooled_priority_order: [eng-platform, eng-all]` in the `admin` block of our Claude apps gateway config and thought that was enough. It boots with a warning and the order hasn't changed. Why?*

The list doesn't work alone. Without `pooled_conflict_rule: priority_list`, the gateway ignores the groups and logs a warning at boot. Set both in `gateway.yaml`:

```yaml
admin:
  pooled_conflict_rule: priority_list
  pooled_priority_order: [eng-platform, eng-all]
```

The dependency runs both ways, as `priority_list` requires `pooled_priority_order`. The list names the groups whose pooled budgets (monthly limits shared by a group) are tried first. It holds up to 50 names, each appearing once and spelled as your identity provider sends it. You need v2.1.319 or later.